**Q: I thought any 401 from our bootstrap server would immediately wipe a user's Claude Desktop configuration. Is that right?**

Not quite. When the bootstrap server, your endpoint that serves per-user configuration, answers `401` or `403`, Claude Desktop generally discards the cached token and prompts the user to sign in again. A `401` on a background refresh is the exception: the app keeps the configuration it is already running.

What follows that background `401` depends on your sign-in setup. If the same sign-in also serves inference, the app treats the `401` as an ended session and asks the user to sign in again. If it doesn't serve inference, the app retries at the next check and shows no prompt.